Pixels are not what Claude counts when it reads a picture. Claude divides the image into square patches 28 pixels on a side, and any partial patch along an edge is rounded up to a whole one. On Claude 4.7 and later models, which keep a 1920x1080 px image at full size, that grid is 69 patches wide and 39 tall, or 2,691 in all. Written generally, the total is `⌈width / 28⌉ × ⌈height / 28⌉`. Each of these patches is called a visual token.